**Is one bash tool enough for v1 of a Claude API agent, or am I building debt I'll regret?**

One bash tool is the recommended starting point. Bash lets Claude run shell commands, so it covers almost any action you might need, including ones you haven't thought of yet. You add dedicated tools later, one action at a time.

The trigger for each move comes from your harness, the code that receives and executes Claude's tool calls. Give an action its own tool when the harness needs to:

- gate it, for example behind a user confirmation
- render it in custom UI
- audit it
- run it in parallel with other calls

A deploy step that needs approval earns a dedicated tool. An occasional directory listing can stay in bash until one of those needs appears.